Claude Duet is in scope of Anthropic's public bug bounty program. The program rewards valid reports and offers safe harbor for good-faith research, under Anthropic's responsible disclosure policy. Anthropic asks anyone who finds a security vulnerability in Claude Duet, its agent that acts across a user's connected apps, to report it through the program on HackerOne.